A data engineer has Claude Code start a slow validation script in the background after edits. She gave it a time limit, yet one run hung on a large file and kept going well past that limit.

This is expected for an async hook, meaning a Claude Code command hook configured with `"async": true`. Once an async hook is running in the background, Claude Code doesn't enforce `timeout` on it, so the value she set doesn't cut the script off. If the validation needs a time limit while staying a plain async hook, the script has to provide it.

A hook run with `asyncRewake` is treated differently. Claude Code still enforces `timeout` on it. Such a hook also wakes an idle session immediately when it exits with code 2, whereas a plain async hook's response waits for the next user interaction.